After her team's playbooks pass validation, an on-call coordinator wonders how the scheduled jobs actually get switched on in Slack. In Anthropic's On-Call Kit (anthropics/oncall-kit), that is Phase 4, Install, and she does the switching. The phase first verifies that the channel can really read the repo holding the kit. Claude then hands over each routine, meaning a standing task it runs in the channel on a schedule or trigger, as a short ready-to-paste message with the team's real channel and tool names already filled in. A human pastes these messages into the Slack channel one at a time, starting with the smallest scope. Pasting is the gate for this phase: a routine goes live only when a person puts it in the channel.